Two siblings compare notes. Ana is moving from her personal Claude plan into her architecture firm's Team organization. Her brother Luis is deleting his Claude account altogether. Both have banks connected and wonder whether they must remove them by hand.

In these two cases, Claude does the unlinking itself. Their banks are linked through Personal Finance, a US-only beta on Pro, Max, and Ultra plans that isn't available on Free, Team, or Enterprise plans. For Ana, Claude unlinks the banks when she starts the move to a Team or Enterprise organization. For Luis, Claude unlinks them automatically once he deletes the account, but this happens after the deletion is processed. Simply letting a paid plan end is different: the banks then stay linked until the person unlinks them.